A developer writing a recipe-suggestion feature for a smart kitchen display works in a language that has no official Anthropic SDK. She can send HTTPS requests, but she needs to know the minimum that each call must carry.

The Claude API can be called over raw HTTP. A basic request to the Messages endpoint sends three headers: `Content-Type: application/json`, `x-api-key` holding the API key, and `anthropic-version: 2026-10-21`. In that order, they give the body's format, authenticate the caller and name the API version. A cURL call shows the shape that she can port to her language:

```bash
curl https://api.anthropic.com/v1/messages \
  -H "Content-Type: application/json" \
  -H "x-api-key: $ANTHROPIC_API_KEY" \
  -H "anthropic-version: 2026-10-21" \
  -d '{
    "model": "claude-opus-5-6",
    "max_tokens": 16000,
    "messages": [
      {"role": "user", "content": "Suggest a dinner using leeks and eggs."}
    ]
  }'
```

Two more headers are conditional: `anthropic-beta` for beta features, and `anthropic-workspace-id` for a key scoped to the whole organization.